**Getting a multi-file Code Artifact version as a ZIP archive**

A Code Artifact version containing more than one file can be received as a ZIP archive from Anthropic's Compliance API by setting `multi_file_format=zip`. This does not apply to Claude Docs or Claude Sheets, the Artifacts with an `artifact_type` of `claude_docs` or `claude_sheets`. The version's content forms the response body, delivered as a chunked stream without a `Content-Length`. Both an `artifact_id` and a `version_id` go in the path of the endpoint, Download Code Artifact Version Content:

```
GET /v1/compliance/apps/code/artifacts/{artifact_id}/versions/{version_id}
```